A product manager at a property-listings company asks an engineer how many seconds a planned prompt trim will remove from their Claude API description writer. The engineer can honestly promise a direction, since fewer uncached input tokens mean a shorter time to first token. A number is a different matter.

For any Claude API latency lever, the expected direction of the effect is known ahead of time and the size is not. The seconds depend on five things: the model, the workload, traffic load, time of day and the network. A figure borrowed from another team's app can therefore miss. Until there are measurements, the engineer can rank proposed changes as largest, medium or small without quoting figures, then time the trimmed prompt on the company's own listings and check the descriptions on an eval.